**Why did my Claude stream begin with text when I asked for summarized thinking?**

*My handler for the Claude API treats the first block as thinking, always. I send `thinking={"type": "adaptive", "display": "summarized"}` from Python, yet one response had only an answer and my code broke. Is this a bug?*

It is expected behavior. With adaptive thinking, the thinking block is optional: Claude is free to skip reasoning, and the stream then opens directly with a text block. Requesting a summary does not guarantee that a thinking block exists. Remove the assumption about position and branch on types instead. Read `event.content_block.type` on each `content_block_start` event, and check `delta.type` for `thinking_delta` or `text_delta` on each `content_block_delta` event. Code written that way handles responses with and without thinking.